The file naming convention in the initiating-coverage skill, from the equity-research plugin of Anthropic's financial-services GitHub repository, tells Claude how to save the output of Task 1 (Company Research). The document is a Markdown file whose name follows this pattern:

```
[Company]_Research_Document_[Date].md
```

The company name comes first and the date last, with `Research_Document` between them and underscores joining the parts. As an illustration, the skill gives `Tesla_Research_Document_2024-10-27.md`.